A client who has not decided whether to accept a settlement offer, an unresolved research gap or an awaited response from opposing counsel's office goes under "What's open" in a clinic handoff memo. Frequency and means of contact, language preference, trust-building notes, scheduling circumstances and upcoming planned contact go under "Client relationship". Both headings belong to the memo template used by the `/semester-handoff` skill in Anthropic's legal-clinic plugin, Claude for Law School Clinics.